Carlos does the bookkeeping for a self-employed architect who recently moved her Claude Pro subscription to yearly payments partway through a month. While reconciling her records, he wants to confirm that the leftover part of that month was accounted for, and he has started working it out in a spreadsheet.

The invoice already shows it. After a Claude Pro plan changes from monthly to annual billing, the credit for unused monthly time is listed as a separate line item on the first annual invoice. Carlos should open that first annual invoice and look for the distinct credit line rather than estimating the amount himself. The credit is applied automatically when the subscriber completes the switch through Settings > Billing, "Adjust plan," "Get Pro annual plan," and "Confirm subscription."